SDK auto-pagination in the Claude client SDKs is an iterator that follows the `next_page` cursor automatically. With `client` as an SDK client, each form below walks every session in the beta Sessions API:

```text
Python:     for session in client.beta.sessions.list()
TypeScript: for await (const session of client.beta.sessions.list())
Go:         client.Beta.Sessions.ListAutoPaging()
Java:       client.beta().sessions().list().autoPager()
C#:         (await client.Beta.Sessions.List()).Paginate()
PHP:        $client->beta->sessions->list()->pagingEachItem()
Ruby:       client.beta.sessions.list.auto_paging_each
```

The iterator moves forward only. Going back a page means reading `prev_page` from the response and passing it as the `page` parameter yourself.